A write-up of what you now understand is a follow-up you can request from Claude on Claude.ai after working with an interactive visual, such as a regression scatter whose points you placed and dragged. The visual brought one gap in your understanding to the surface. Having Claude put the new understanding into words often exposes the next gap, which gives you something specific to explore afterward.